Context isolation is part of the grader's design in Claude Managed Agents outcomes (beta). An outcome is a session's target result, and the grader is the evaluator that the harness provisions automatically to check the agent's artifact against a rubric of criteria. The grader does this work in a separate context window instead of the one that the main agent uses. The purpose of the separation is to keep the main agent's implementation choices from influencing the evaluation.